With a meetup talk two weeks away, a developer who built a wedding-seating planner on Claude Opus 5 is drafting a slide about the model behind it. She has already read Anthropic's safety testing results for the model. Now she wants to know what Anthropic decided about putting the model into use, and she has spent an hour hunting for a second report on that subject.

She already has the right document open. The deployment decisions for Claude Opus 5 are recorded in the Claude Opus 5 system card, which is also where the model's safety evaluations are reported. One link, https://www.anthropic.com/claude-opus-5-system-card, serves for both topics. On her slide she can cite that address once, name the model as Claude Opus 5 (released July 24, 2026), and draw on the card both for what was evaluated and for what was decided about deployment.